**For `CustomToolUseID` in the Go SDK, I assumed I pass my tool's name. Is that right?**

No, the field identifies a call, and the tool's name does not belong there. When an agent in a Claude Managed Agents session calls a custom tool (a tool your application runs), the session emits an `agent.custom_tool_use` event. `CustomToolUseID` on `anthropic.BetaManagedAgentsUserCustomToolResultEventParams` takes that event's ID, a session event ID that looks like `sevt_abc123`.

```go
result := &anthropic.BetaManagedAgentsUserCustomToolResultEventParams{
    CustomToolUseID: "sevt_abc123",
    Content: []anthropic.BetaManagedAgentsUserCustomToolResultEventParamsContentUnion{{
        OfText: &anthropic.BetaManagedAgentsTextBlockParam{Text: "All 42 tests passed."},
    }},
}
```

Keep the event's ID while your tool runs, then use it in place of the sample value. The struct goes into the `OfUserCustomToolResult` variant of an event sent with `client.Beta.Sessions.Events.Send`.